**Why long agent tasks get expensive quickly**

A 40-turn agentic task on the Claude API sends its first turn 40 times. By default the system prompt, tool definitions and all earlier turns go out again with every request, so cost rises roughly as the square of the number of turns. Because so much input is repeated, the first lever to enable is prompt caching, which discounts those resends. Anthropic's measurements usually found it the biggest cost lever available.